**Shipped a prompt change to our Claude Managed Agents agent and the results got worse. Is there a way back?**

Yes, provided you updated the existing agent instead of creating a fresh one. In Managed Agents (beta), every update that changes an agent creates a new immutable version, which is what allows a rollback when a change regresses. A new session can name the earlier version in its `agent` field with `{type: "agent", id, version}`.

The same versioning lets you A/B test: start some sessions on one version and some on another, side by side, and compare them.

Both depend on reusing one agent object. If your code calls `agents.create()` on every run, you get a pile of separate agents with no shared version history, and neither rollback nor A/B testing works.